**My MCP client asked for task notifications and got error `-32021`. What does it want?**

The server is reporting a missing capability. Under the MCP Tasks Extension (SEP-2663, created 2026-04-27), when a client requests task status notifications without declaring the `io.modelcontextprotocol/tasks` extension capability, the server MUST reply with a JSON-RPC error that specifies what is missing. SEP-2663's example uses `-32021`, labeled MISSING_REQUIRED_CLIENT_CAPABILITY:

```json
{
  "jsonrpc": "2.0",
  "id": 12,
  "error": {
    "code": -32021,
    "message": "Missing required client capability",
    "data": {
      "requiredCapabilities": {
        "extensions": {
          "io.modelcontextprotocol/tasks": {}
        }
      }
    }
  }
}
```

Look in `data.requiredCapabilities` to see what to add, declare the extension in your per-request client capabilities, and retry. Avoid matching on the `message` string, since that example text is non-normative.